**Keeping my library attached between prototypes in Cowork**

*I build clickable prototypes in Claude Cowork most weeks. Is there a way to keep our component library and conventions in place for this kind of repeated work?*

Create a Cowork project from your working folder, meaning the folder on your machine that holds the spec, component library export, tokens and sample content that Cowork reads. Once the folder is a project, your library and conventions stay attached. This step is suggested for people who prototype regularly. For a single prototype, pointing Claude Cowork at the folder is enough to get a build.